Suppose a Go tool prints `b.Thinking` for each `anthropic.ThinkingBlock` in a Claude API response and nothing appears. On Opus 4.7+, Sonnet 5+, Mythos 5/5.1/5.2 and Fable 5/5.1/5.2 that is the default, because the display of thinking (Claude's internal reasoning) is omitted unless the request asks for it. Seeing the text is an opt-in made on the adaptive thinking config of the Anthropic Go SDK:

```go
adaptive := anthropic.ThinkingConfigAdaptiveParam{
    Display: anthropic.ThinkingConfigAdaptiveDisplaySummarized,
}
```

The address of that value is then passed as `OfAdaptive` in the request's `Thinking` union. The setting that fills in the text is `Display`.